# How to connect a lab server to Claude Science over SSH

Claude Science can run analysis code on a server, lab machine, or cluster that you connect. SSH is one of the two ways to connect such a machine, and it works with Linux machines and Apple silicon Macs. It suits you if a firewall blocks remote control, the other method, or if you already use SSH.

**Know the risk first.** An SSH connection lets Claude run shell commands under your account with no sandbox. Whatever you can do on that machine, Claude can do too, including changing and deleting files. In **Auto** mode there is no prompt before each command, although an automated safety check reviews the command first.

**Steps** (Claude desktop app version 18.57950 or later):

1. Open **Science** in the sidebar of the Claude desktop app.
2. Under **Remote compute**, select **Add compute**, then **Connect over SSH instead** if that option appears.
3. Choose your machine from the list, or select **Add SSH connection** to add one.
4. Select **Connect**. If you see **Start new chat**, select it and send the message.
5. Select **Allow** when Claude asks. From then on, your other chats in the app can use the machine as well.

**If you work on Windows**, prepare your key before step 3. The app ignores SSH keys and SSH config stored inside Windows Subsystem for Linux (WSL), so copy the key into the `.ssh` folder of your Windows user folder.

**While Claude works**, leave the desktop app open and stop your computer from sleeping. Your own programs and any Slurm jobs go out as shell commands, so they run without a sandbox as well.